**Q: How do I word a request to the Informatica plugin for Claude if I want to find trustworthy tables, or see whether a column is sensitive?**

Plain sentences work, and the plugin's Claude marketplace listing gives a sample for each case. For finding governed data, its example is: "Find certified tables with customer revenue data and tell me who owns them". That single prompt asks for a subject, a certification status and ownership together.

For checking sensitivity before querying, the example is: "Is the customer_email column in the billing schema classified as sensitive, and what policies apply to it?" Here the prompt names both the column and its schema, then asks about classification and policy. The plugin provides catalog discovery for Informatica Intelligent Data Management Cloud (IDMC) and requires an IDMC tenant and the Informatica Catalog Discovery connector.